**A teammate dislikes terminals. What can they do in a browser?**

*We're evaluating self-hosted Claude Managed Agents, and one of us would prefer clicking to typing `ant` commands. How far does the web interface go?*

Your server has its own console, a browser interface. A session's page there updates as the agent works, and it lets you send the agent a message. Creating agents and starting sessions can be done in the console too. It does require single sign-on. On the Docker Compose development stack, you can try it with the release's mock sign-in provider, opening `http://127.0.0.1:8400/` in a browser on the same machine. That provider gives an administrator's token to anyone who reaches it, so limit the trial to throwaway data.